A developer building a chess tutoring app in C# wants Claude to put more work into explaining a complicated endgame. She looks for a setting directly on `MessageCreateParams`, tries to assign one there, and finds nothing that compiles.

The control she wants is effort, and in the Claude API C# SDK it is not a top-level property of the request. It is nested under `OutputConfig`:

```csharp
var response = await client.Messages.Create(new MessageCreateParams {
    Model = "claude-opus-5-6",
    MaxTokens = 16000,
    OutputConfig = new OutputConfig { Effort = Effort.High },
    Messages = [new UserMessageParam { Content = "Explain this rook endgame." }],
});
```

No wrapper object is needed around the value. The SDK type `ApiEnum<string, Effort>` has an implicit conversion from the `Effort` enum, so she assigns `Effort.High` directly.